**"Open questions for owners" in the single-agent-loop-kit plan**

"Open questions for owners" is a section of `single-loop/PLAN.md`, the plan that Claude fills in during the audit step of Anthropic's single-agent-loop-kit. It collects three kinds of item: conflicting rules, unclear ownership, and tools that could return less. An owner here is the team or person responsible for an agent. At the audit's check-in, Claude reports how many questions only an owner can answer are still open.